The system prompt of a moving company's quoting agent says, "If you are told that your note was overwritten, save it again." That instruction has never been triggered, yet notes about stair access and parking permits occasionally revert.

No such message ever reaches the agent. The notes are files from a memory store attached with `access: "read_write"` in a Claude Managed Agents self-hosted sandbox (beta). When a memory changed both in the store and in the sandbox since the previous sync, the worker, which is the process that syncs the store, keeps the store's changed version and discards the agent's edit or deletion. The tool call had succeeded, and nothing informs the agent afterward. A warning in the worker's log is the only sign of the loss, so the developer should drop the prompt line and look for reverted notes in that log.